# How to turn on todo tracking in the Claude Agent SDK and know what to expect

These steps apply to the TypeScript and Python Claude Agent SDKs running Claude Code v2.1.268 or later, on a model other than Claude Opus 4.7, Claude Sonnet 4.6, Claude Haiku 4.5 or an earlier one. The named models and their predecessors already have the task-tracking tools, which Claude uses to keep a written todo list.

**Step 1: pick one opt-in.** Any of these three works:

- Put the name of one task-tracking tool, such as `TaskCreate`, in `allowedTools` (TypeScript) or `allowed_tools` (Python).
- Include the tools in the `tools` option. That option limits the session's built-in tools to the names it contains, so add the task tools next to every other built-in tool you use.
- Pass `CLAUDE_CODE_ENABLE_TODO_TOOLS=1` through the `env` option:

```typescript
options: { env: { ...process.env, CLAUDE_CODE_ENABLE_TODO_TOOLS: "1" } }
```

**Step 2: match your handler to the tool set.** Claude Code supplies `TaskCreate`, `TaskGet`, `TaskUpdate` and `TaskList` wherever task tracking is available. With `CLAUDE_CODE_ENABLE_TASKS=0` set, it supplies `TodoWrite` instead of those four, and code that filters on `TaskCreate` finds nothing.

**Step 3: test with a prompt that warrants todos.** Once the session has the tools, Claude writes todos for most multi-step work: jobs with three or more distinct actions, prompts that list multiple items, longer operations where progress tracking helps, and explicit requests for todo organization. A prompt such as "Create a static website with a home page, an about page, and a shared stylesheet, and track progress with todos" both lists items and asks directly. A very short or single-step request makes a poor test, because Claude may skip todos for it.